**`org_max_permission` (TypeScript Agent SDK)**

`org_max_permission` is an optional field of `McpServerToolPolicy`, the entry that sets a permission policy for one MCP tool. It holds a per-tool ceiling that an organization admin sets, and it takes one of three values:

```typescript
org_max_permission?: "allow" | "ask" | "blocked";
```

An in-process MCP server ignores the field, so leave it unset in an `McpSdkServerConfigWithInstance`. The policy list that contains these entries requires Agent SDK v0.3.301 or later and Claude Code v2.1.301 or later.